Windows users of Claude Code saw two rounds of better danger detection in consecutive releases. Dangerous removals of drive roots like `C:\` and `C:\Windows` were detected better from version 2.1.84, and detection of dangerous PowerShell commands was improved in version 2.1.85. Version 2.1.84 was also the release that introduced, as an opt-in preview for Windows, the PowerShell tool.